**One of our people opened Office on her Windows laptop this morning and all her Claude add-in chats seem to have vanished. Before I panic, is there something simple to try?**

Check which account Office is signed into. On Windows, the Claude Office add-in's storage path includes the signed-in Office account. If Office is using a different account from the one the chats were created under, the add-in reads a different folder and the history looks gone. Signing back into the original account brings it back on its own, with no copying needed. The export-data guide in the claude-for-msft-365-install plugin says this case is worth checking first because it needs no recovery at all.